**After migrating to `computer_toolset_20260801`, should I add the 466–499 system prompt tokens on top of the toolset's overhead?**

No. That range belongs to the two earlier beta versions of Claude's computer use tool, `computer_20251124` and `computer_20250124`. On those versions, the fixed cost has two parts: 466–499 tokens added to the system prompt, plus about 735 input tokens for each tool definition. The 735 number comes from a measurement with `computer_20250124`.

Neither figure applies to `computer_toolset_20260801`. Its overhead of about 4,500 input tokens with default members already includes both the member tool definitions and the tool use system prompt, so adding the older numbers would overstate your cost.